Back from a long leave, Sofia, a mobile developer, asks Claude Code to review a teammate's pull request in the cloud. It refuses, saying that no GitHub account is connected or that the connection expired.

A pull request ultrareview, started with `/code-review ultra <PR#>` or `claude ultrareview <PR#>`, clones the repository in the cloud with the GitHub account connected to her Claude account. Without a working connection, that clone would fail, so Claude Code stops first, without spending a free run or billing usage credits.

Sofia has two ways to reconnect. She can run `/web-setup`, which connects her GitHub CLI login to her Claude account, or she can connect an account at https://claude.ai/connect-github. She then waits a minute after connecting and reruns the review. In a session where `/web-setup` isn't available, the message names only the claude.ai link. Claude Code versions before v2.1.248 didn't check this before launch.